According to Fastly's listing in the Claude plugin marketplace, the Fastly Agent Toolkit covers the full Fastly development lifecycle. The listing says this runs from writing and linting VCL code, through running Fastly Compute applications locally, to managing services, caching, security and deployment via the Fastly CLI (command-line interface) and API.